**Telling the model when and how to call an MCP tool**

For a model to choose when to call an MCP tool and how, it needs text explaining the tool's action, its return value and the cases where a sibling tool is the better choice, plus one or two example requests. Writing this in JSDoc comments does not deliver it, since those comments are not extracted. The mcp-builder skill's guide to v2 of the MCP TypeScript SDK says the model makes this decision by reading one field that is supplied to `registerTool`, and that field is `description`.